A field or piece of data that exists only because of a Model Context Protocol extension deserves no automatic trust from the party receiving it. The recommended handling is to regard it as untrusted and validate it comprehensively, and this applies on both sides of the connection, client and server alike. These two SHOULD-level recommendations are among the security implications listed in SEP-2133, the MCP Extensions proposal created on 2025-01-21. Later protocol changes appear in the current specification and its changelog, not in that Final proposal.